**I assumed that once `advisor_tool_result` blocks are in my history, I have to declare the advisor tool forever or the API rejects them. True?**

That's mistaken. With the Claude API's beta advisor tool, you can leave the tool out of `tools` on a later turn while `advisor_tool_result` blocks (records of earlier consultations) remain in the history. The blocks cause no error, provided you keep sending the `advisor-tool-2026-03-01` beta header. The model simply can't call the advisor on that turn.

Two separate things can still return a 400. One is omitting the tool while an advisor call is pending. The other is the history-editing check: removal invalidates earlier thinking blocks, and on Claude Opus 5.6, Claude Sonnet 5.6, Claude Fable 5.2 and Claude Mythos 5.2 the check is enforced for every account.